**Q: What exactly gets sent when I test a telemetry destination in the beta Claude API, and can I call the test in a tight loop?**

Test a Telemetry Destination sends one test span, named `anthropic.test`, to the OpenTelemetry destination that the organization registered:

```
POST /v1/organizations/telemetry_destinations/{destination_id}/test
```

The span goes out with the destination's registered headers. It is sent once, without retries, and the endpoint reports the destination's answer. A tight loop is a poor fit: wait 10 seconds between tests of one destination, because a request that comes sooner may be answered with status 429.